A pottery studio's class assistant talks to a kiln-scheduling service that issues a fixed token and to a calendar service that signs in with OAuth. The developer keeps both secrets in a config file and looks for a way to send them along each time a conversation begins.

Claude Managed Agents (beta) stores them in a vault, a collection of credentials that is registered once and then referenced by ID. Both services are Model Context Protocol (MCP) servers, and MCP authentication has two credential types: `static_bearer` and `mcp_oauth`. The kiln token fits the first and the calendar sign-in fits the second. Each credential's `mcp_server_url` must refer to the same server as the `url` declared on the agent. Sessions then name the vault, as in the Python SDK:

```python
session = client.beta.sessions.create(
    agent=agent.id,
    environment_id=environment.id,
    vault_ids=[vault.id],
)
```

The reusable agent definition holds only server names and URLs, with no secrets.